**Where do I get the Default Workspace's ID to match API keys against?**

On Claude API version `2023-06-01` I counted default-workspace keys by looking for `workspace_id` equal to `null`. What's the equivalent on `2026-10-21`?

**Answer:** Call the Admin API's List Workspaces endpoint with `include_default=true`, and take the ID of the workspace named `"Default"`. Then compare each key's `scope.workspace_id` with that ID, since `2026-10-21` removes `workspace_id` from API key responses in favor of `scope`. Your count may shift, and here is why: in `2023-06-01`, `workspace_id` is `null` for a key scoped to the default workspace and also for a key scoped to the organization. The old check lumped the two together. In `2026-10-21`, organization keys have a `scope` of `{"type": "organization"}` and won't match the ID.